An operations director oversees two plants. At one, a timer on a server starts the daily production report. At the other, a supervisor types a request each morning. He wants to know whether the way a report is started changes what comes out.

According to the scheduling document of Claude for Manufacturing, a plugin in Anthropic's claude-plugins-official repository, it should not. The document names three triggers: Claude Code's own scheduling, an operating-system scheduler such as cron, systemd timers or Task Scheduler, and a person asking. It says the plugin's job is to make all three produce the same output.

Two rules buy that consistency, in the document's account. One is idempotence: a re-run for the same production day rewrites that day's report rather than appending a second. The other is the no-questions rule, under which the unattended run asks nobody anything.